**One helper for service accounts, issuers and rules?**

*I'm writing a Python wrapper over Anthropic's Admin API. Do service accounts and the two workload identity federation resources look alike enough to share code?*

Their method names match. In the Python SDK (releases from August 26, 2026 on), each of these accessors has `create`, `list` and `archive`:

```python
accessors = [
    client.beta.organization.service_accounts,
    client.beta.organization.federation.issuers,
    client.beta.organization.federation.rules,
]
for accessor in accessors:
    for item in accessor.list():
        print(item)
```

They share an authentication requirement too. All three take an `org:admin` OAuth bearer token and reject API keys, so the `client` above must be authenticated with that token. The default client picks it up from `ANTHROPIC_AUTH_TOKEN`, but it prefers `ANTHROPIC_API_KEY` when both variables are set. Note the nesting: issuers and rules sit under `federation`, while service accounts sit directly on `organization`.